Before any text is drafted, Claude is directed to settle what kind of update is needed and who will read it, and then to gather context from connected tools. Only after those three steps does it generate the update, and a final step covers review and delivery. This five-step order is the workflow set out in stakeholder-update, the status-writing skill in Anthropic's Product Management plugin.